**Why the MCP tunnel TLS paths start with `/data`**

Certificate paths such as `cert_file: /data/tls.crt` and `key_file: /data/tls.key` are container paths. In the Docker Compose stack for MCP tunnels on Claude Platform (research preview), the host's `./data` directory appears read-only at `/data` inside `mcp-proxy`. Those two paths form the `tls` block of a file that also sets `listen_addr: ":8080"`, `log_level: info`, `tunnel_domain: ${TUNNEL_DOMAIN}` and `routes`, plus `shutdown_timeout: 30s` with programmatic access. That file is `config/mcp-proxy.yaml`, mounted as shown:

```yaml
volumes:
  - ./config/mcp-proxy.yaml:/etc/mcp-gateway/config.yaml:ro
  - ./data:/data:ro
```